**Combining models to build simulations for any role**

Employers need a hiring tool flexible enough for the skill requirements of any role yet fast and easy to deploy, according to Skillfully CEO Brett Waikart. To meet that need, Skillfully built infrastructure in which several AI models work together to produce a seamless simulation with no additional model training. Waikart compared assembling what employers request, using Claude and this system, to "building with Legos." The company calls the infrastructure "Lego LLM," as Anthropic's case study records.